# How to step the effort level up or down from the keyboard in Claude Code

Claude Code's effort level trades token spend against capability. If your version and connection support the effort shortcuts, you can move it one step at a time from the prompt input.

1. Put the cursor in the prompt input.
2. Press `Shift+Up` or `Ctrl+X =` to go one level higher, for example from medium to high. Press `Shift+Down` or `Ctrl+X -` to go one level lower.
3. With the `Ctrl+X` versions, lift your finger off Ctrl before the second key. Terminals such as Apple Terminal don't send `Ctrl+=`.
4. If the question **Change effort level?** appears, weigh the cost before you confirm. Confirming can make Claude's next response slower and more expensive because of a prompt cache miss.
5. Watch the footer, which shows the new level briefly. Claude might still be working at the old level at that moment.

A level chosen this way holds for the current session only. The session header also names a level, in wording like "with low effort", and that value comes from your effort setting or from the model's default.

The `/effort` command is another way to pick a level. In a terminal session, the next message you send after `/effort` confirms runs at the new level, while a turn already under way may finish at the old one, which is expected. To switch sooner without interrupting, type something like `keep going` and press `Enter`. The message is queued, and Claude receives it when its current tool calls finish, or at the end of the turn at the latest.

To disable the shortcuts, unbind every key listed for the two keybinding actions `chat:increaseEffort` and `chat:decreaseEffort`.